"Exempt the tunnel client" is one of two inspection choices for an MCP tunnel in Claude Enterprise whose network forward proxy intercepts TLS. Under this choice, an install that uses a setup token adds the forward proxy's certificate authority (CA) certificate to a single image, `tunnel-gateway`, which runs the setup component. An install that uses your own certificates and no setup token adds the CA to neither image, so you skip the image build and go on to configure the forward proxy.